**Q: A paper says its statement is "strictly stronger" than an earlier one because it's over a smaller set. How would I verify a claim like that?**

Check the quantifier first. Pattern 58 in the math-olympiad plugin's verifier_patterns.md, "Quantifier direction on domain size", says that before claiming one statement is "strictly stronger" than another because its domain is smaller, you check whether the quantifier is ∀ ("for all") or ∃ ("there exists"). The domain is the set over which the quantifier ranges.

The method is simple: say the statement out loud with the quantifier explicit. Shrinking the domain under ∀ drops requirements, while shrinking it under ∃ drops witnesses. Only one of those directions is "harder", so a smaller domain alone does not settle which statement is stronger.